# Decision guide: can you still use Claude Sonnet 4.6, and what should you use otherwise?

Anthropic removed Claude Sonnet 4.6 for some plans in December 2026. Whether it is still open to you depends on the product and the plan.

**You call the model through Claude Platform (the API).** Sonnet 4.6 is still available there. The removal concerned the model selector in Claude and the model list in Claude Code, and it did not affect the API.

**You are on a Team or Enterprise plan.** Sonnet 4.6 remains available on these plans, and that includes Claude Code.

**You use chat or Claude Cowork on Free, Pro, Max, or Ultra.** The model selector stopped offering Sonnet 4.6 on December 8, 2026. Choose Claude Sonnet 5.5, which Anthropic recommends in its place.

**You use Claude Code on Pro, Max, or Ultra.** The cutoff here came later, on December 17, 2026, when Sonnet 4.6 left the model list. Sonnet 5.5 is again the recommended choice.

**You want a record of earlier Sonnet 4.6 conversations.** You don't need access to the model for that. Exporting your Claude data gives you a copy of your chats, and you can do it at any time.

Someone who uses Claude in more than one way should answer the question separately for each. A person on a Max plan who also builds on Claude Platform, for example, can no longer pick Sonnet 4.6 in chat, Cowork, or Claude Code on that plan, yet can still use it through the API.